**Does "promptable" only apply when the product returns conversational text? Ours produces video.**

The output doesn't have to be conversation. Claude Platform classifies offerings as promptable or non-promptable by what end customers can do, and promptable offerings return different kinds of results:

- A video generator lets customers describe any scene and returns a video of whatever they described.
- A coding assistant takes a description of any feature, fix, or script and returns code and explanations.
- An open-ended drafting tool lets customers request a document and direct edits to any part of it, and returns text on any subject they steer it to.

If your customers can describe any scene and receive that video, your product matches the typical video generator and is promptable.